**Reviewer's Checklist: Human Control Points in Anthropic's Finance Products**

Anthropic's descriptions of Claude for Financial Services and Claude for Financial Advisors specify where a person reviews or decides. This checklist gathers those points by workflow.

**1. Credit underwriting in commercial banking**
- Credit memos, underwriting models, financial spreads, and covenant analysis are drafted in Excel.
- Claude's assigned tasks are pulling spreads, running ratios, and structuring the writeup.
- The credit decision belongs to the banker.

**2. Actuarial review in insurance**
- Actuarial workbooks and regulatory filings are reviewed directly in Excel.
- Claude's part consists of validating formulas, flagging anomalies, and drafting filing narratives.
- Sign-off on reserves stays with the insurance team.

**3. Advisory work**
- Claude for Financial Advisors links to custodian, portfolio, planning, and CRM (customer relationship management) systems.
- Its plugin spans onboarding, meeting prep, portfolio reviews, proposals, and compliance reviews.
- The plugin comes with review steps and an audit trail built in.

**4. Vendor facts that apply to Anthropic itself**
- Anthropic's certifications include SOC 2 Type II and ISO 27001.
- Customer data on Team and Enterprise plans is not used to train Anthropic's models by default.

The first two workflows state control as ownership of a final call, namely the credit decision and the reserves sign-off. The third states it as features of the plugin. The fourth item is a plan-specific default, so the firm's plan is the detail to confirm.